**`CLAUDE_CODE_VERSION` in the example runner VM setup**

`CLAUDE_CODE_VERSION` holds the Claude Code release to install on a self-hosted runner's VM. In the example setup for Debian or Ubuntu on x86-64, used with the self-hosted Agent Proxy (public beta), root sets it like this:

```bash
CLAUDE_CODE_VERSION=$(curl -fsSL https://downloads.claude.ai/claude-code-releases/latest)
```

Stay in the same shell afterward and run the commands from the `RUN` lines that build the runner image. They install `/usr/local/bin/claude`, owned by root.